A consultant runs a research agent on the Claude API in which a second model advises the main one. His home-made cost tracker multiplies input, output and cache counts by the main model's prices only, so the advising model's work is missing from the total.

Advisor iterations are billed separately, at the advisor model's rate. To include them, he loops over `usage.iterations` and, for each entry whose `type` is `"advisor_message"`, adds its cost priced at that entry's `model`. The Claude Cookbook notebook "Cost Optimization on the Claude API" does this with the Python SDK inside `usage_cost(usage, model, batch)`, its helper that converts token counts to dollars:

```python
for it in getattr(usage, "iterations", None) or []:
    if getattr(it, "type", None) == "advisor_message":
        cost += usage_cost(it, model=it.model)
```

The helper looks prices up by model name, so his price table needs a row for the advisor model too.